Outbound traffic from a landscape-design studio's agent server carries whole plant schedules, even though those files are read inside sandboxes on the studio's own hardware. The developer wonders why file text is leaving at all, and whether a different provider would change where it ends up.

This is how self-hosted Claude Managed Agents makes model calls. Each call carries the conversation so far, including prompts, tool inputs, and tool results, so a plant schedule returned by a file tool becomes part of what is sent. The recipient is the inference provider, the service that answers the server's model calls. It is the Claude API by default, and another provider can be configured.

The server connects directly to Anthropic only when the provider is the Claude API. With Microsoft Foundry, the server connects to Microsoft Foundry instead, but Anthropic still operates the model and processes those calls.